The case-brief skill in the claude-for-legal law-student plugin has a specific instruction for cases with famous but contested interpretations. Claude is told to give the majority reading of such a case and to attach this flag:

```
[VERIFY: check your casebook and professor's framing]
```

The flag sends the law student to their casebook and to their professor's treatment of the case to check the reading.